**Launchers and run dialogs are as risky as terminals**

Launchers and run dialogs sit in the same category as terminals for Claude's SDK computer toolset (beta, Python and TypeScript). While any of them holds keyboard focus, the `type`, `key` and `hold_key` tools run whatever Claude types, and a click can start a program. Keep all three kinds off the desktop unless the task needs one. Where one is needed, two precautions apply: a person is asked before keyboard input and before clicks, and the desktop is isolated so that a command reaches no further than the task requires.